**When a Claude Code skill beats a hook**

A skill gives Claude Code instructions that Claude reads and applies with its own judgment, whereas a hook fires at a lifecycle event without Claude deciding. Pick the skill when Claude should decide how to apply the steps, or when the content is knowledge rather than a script. Skills suit workflows that need reasoning, multi-step tasks, and reference material. A `/release` checklist, your API style guide, and a debugging playbook are all examples.